Token calculation follows one rule across the first two turns of a Claude API conversation with thinking and tools. On the turn where Claude requests a tool, and again on the turn where the application returns the `tool_result`, all input and output components count toward the context window. All output components are also billed as output tokens, whether they are thinking, text or tool use. The thinking block passed back with the tool result is an input component of the second turn, so it occupies window space there as well.